**Troubleshooting order for a misread chart**

*Experienced dev, new to Claude's vision. It got my chart wrong. Do I go straight to Anthropic support?*

Support is the last of three steps.

1. Inspect the image itself. It should be clear, high in quality, and oriented the right way up.
2. If the image is fine, work on the prompt, using prompt engineering techniques to improve the result.
3. When the wrong interpretation persists after both, report it. In claude.ai you can flag the output with the thumbs up/down buttons, or you can contact the support team at support.claude.com.

That feedback helps improve Claude.